**`slack_channel` and `slack_workspace` as source types**

`slack_channel` in a setting's `sources` entry marks the Slack channel's own value and comes with `slack_channel_id`. `slack_workspace` marks a value inherited from the workspace and comes with `slack_workspace_id`. When a workspace turns Claude off, a channel read with `include_inherited` shows `enabled: false` in `settings` and this entry in `sources`:

```json
"enabled": {
  "type": "slack_workspace",
  "slack_workspace_id": "slws_011CZkZnWa7xPc3uJfZe5LgT"
}
```

Both types belong to the Claude Tag API (beta, Claude Enterprise organizations only).